**What `sshHostAllowlist` does not control**

`sshHostAllowlist` in Claude Desktop on 3P (third-party) turns on SSH sessions in Code for the hosts it names, but it does not limit network access. The app's rules also may not carry over to the remote machine. An SSH host's own Claude Code managed settings replace the app's rules, unless those settings have `parentSettingsBehavior` set to `"merge"`.